The mechanism behind programmatic tool calling (PTC) on the Claude API is code written by Claude. In that script, each tool is invoked like a function, and whatever it returns is processed with normal control flow: a loop can repeat a call, a filter can drop unwanted records, and a branch can decide what to call next. The place where this script executes is the code execution container, the Anthropic-hosted sandbox that backs the code execution tool.